**Pre-launch checklist for a web app that uses the Claude API**

Go through these checks before shipping a website feature that calls Claude.

1. **The credential lives on the back end.** Any visitor can read a credential that appears in a webpage's code. The usual arrangement has the front end call your own back end, which keeps the credential and makes the Claude API call.

2. **No front-end code calls the API by accident.** Search the browser code for `dangerouslyAllowBrowser`. Setting this TypeScript SDK option to `true` makes the SDK send the following header:

   ```http
   anthropic-dangerous-direct-browser-access: true
   ```

   A call made straight from a browser is a cross-origin (CORS) request, and the API accepts it only with that header. Taking this route exposes the key to everyone who uses the page. Certain organization and workspace settings also block such calls whether or not the header is present. The TypeScript SDK guide describes the cases where exposing a key this way is acceptable.

3. **The back end builds its own request.** If a route relays traffic that began in a browser, confirm that it constructs a new request to the Claude API. A request passed along unchanged still carries the browser's `Origin` header, and the API handles it as a browser request.

4. **Outbound calls carry no `Origin` header.** The header requirement in check 2 and the settings-based block are both limited to requests that include `Origin`. Browsers attach it, and server-side HTTP clients normally leave it out. Inspect one outgoing request from the back end to confirm that it is absent.